Kenji coordinates invention submissions at a university lab and is writing a short guide for researchers. He wants the exact names of the tools that deal with inventions when the lab's Lightbringer organisation is connected to Claude.

The Lightbringer plugin, a patent and invention management plugin in the Claude marketplace, lists eight invention tools:

```
create_invention
get_invention
get_invention_feedback
get_invention_template
list_inventions
submit_invention
update_invention
validate_invention
```

These sit alongside the capabilities the listing describes: drafting invention disclosures against the Lightbringer authoring template, validating them against the schema, updating or submitting them for review, and getting structured feedback on clarity, problem framing, and completeness. Kenji copies the eight names into his guide exactly as written, so researchers recognise them when working in the chat.